**Where to begin automating: new plugin or existing one**

How much preparation CI publishing takes depends on whether the plugin exists yet. If it already sits in a `manual` marketplace, there is nothing to find or create: pick the version members should get, save its ID, check its content scan, and pin it. Whether it was pinned before makes no difference. A plugin that does not exist yet first needs a marketplace located and the plugin created. Pinning is permanent in both cases. These actions form the one-time setup of the Claude Enterprise Plugins API release pipeline, which precedes the per-build steps.